**Is it accurate to label Claude's effort setting "ZDR eligible, full stop" in the notes I keep on API features?**

Drop the "full stop". Requests to `/v1/messages` that use `effort` are eligible for zero data retention (ZDR), but that eligibility has a condition attached: restrictions apply to Covered Models. A correct note reads "eligible, with restrictions for Covered Models", and anyone relying on it should check whether their model is a Covered Model.

The same usage, `/v1/messages` with `effort`, is also HIPAA eligible.

As background for your notes, effort is the Claude API control over how many tokens Claude spends on a response. On the Messages API you set it as `output_config.effort`, and the model's default level applies when you leave it out.